Moving to a token as the credential for your model gateway is a swap, not an addition, on self-hosted Claude Managed Agents with the default provider. Leave the old API key in place and the server sends that key to the gateway in place of the token. Look for the key in `.env` on Docker Compose, or in the Kubernetes Secret `cma-server-upstream` (named differently when `earlierNames: true` is in the server values file). One change should both set `ANTHROPIC_AUTH_TOKEN` and remove `ANTHROPIC_API_KEY`.